Liquid Skills is a plugin listed in the Claude marketplace at claude.com/marketplace/plugins/liquid-skills. It is aimed at work on Shopify themes. According to its listing, the plugin covers three subjects for those themes: the fundamentals of the Liquid language, coding standards for CSS, JS and HTML, and WCAG accessibility patterns. The listing's own one-line description reads: "Liquid language fundamentals, CSS/JS/HTML coding standards, and WCAG accessibility patterns for Shopify themes".